Claude Haiku 5.5 supports two of the three ways to retry a refused request on another model. Client-side fallback (in beta, one setting on the SDK client) works, and so does a retry you write yourself. Server-side fallback (in beta, where the API retries inside one request) does not. A refusal on Claude Haiku 5.5 also has no fallback credit, the credit that your own retry would otherwise redeem to avoid paying for a second cache write.